**Why the built-in `gh api` may be off on a self-hosted runner**

Where settings guard Claude's GitHub tools by name, a Claude Code self-hosted runner leaves its built-in `gh api` switched off by default. This default dates from version 2.1.328 and is tied to that condition. An operator who wants the built-in `gh api` available there can enable it by passing a flag with the value `true`:

```
--use-anthropic-gh true
```